Classifiers are the automated safety checks that Claude Fable 5.2, Fable 5.1, and Fable 5 run on every user request. When a classifier blocks a request, most of the time a less capable Claude model may answer in place of Fable, a visible handoff called a fallback. Some requests are blocked with no fallback at all. The classifiers do not stop at the latest message: they review everything the model reads, including memory, content from connectors, web search results, and files. A block can therefore come from content the user never typed.